Picture a service that sends Claude a different long transcript on every API call, preceded by a short fixed instruction. Nearly all of its input is unique to the request, and unique payload can never be read from a cache. Only the fixed instruction is both shared and unchanged byte for byte, so little is left to reprice. Prompt caching offers this workload a small gain, and the same holds for an application that already caches its stable input well.